# Timeline: Six Months of a Claude Cowork Rollout

Anthropic's guide "Deploying Claude across your organization" argues that deploying the technology is the easy part and that getting an organization to actually use it is much harder. It lays out a month-by-month framework for scaling Claude Cowork in three phases, each tied to a numbered adoption level and each with a different audience, motion and success signal. "Champions" are the early adopters who lead the first stages.

**Month 1: Evaluate.** Champions aim for Level 1, familiarizing themselves with the product. The organization runs a security review, identifies 2-3 champion teams, installs pre-built plugins and connects 1-2 core systems. The expected signs are champions reporting back use cases and the first "this saved me an hour" moments.

**Months 2-3: Pilot.** The target for champions rises to Levels 2-3, where they build and schedule their own skills. Champions run real workflows, join weekly check-ins, are measured against defined criteria and demo wins to adjacent teams. Progress should appear as measurable time savings, custom skills that champions build and schedule, and pull from other teams.

**Months 4-6: Scale.** The audience widens from champions to the department, which aims for Level 4, where what the champions built is provisioned as department plugins for everyone else. The work consists of setting up an admin-provisioned plugin marketplace, encoding pilot learnings as org-wide skills and onboarding the next wave of users. Three results are expected: skills shared across teams, new hires ramping on encoded workflows, and declining support tickets for "how do I."